**We use Claude Desktop with Vertex AI, and our Google logins are federated to an outside identity provider. People keep ending up on the wrong account at the Google account screen. Can an admin steer them?**

Yes, with the `inferenceVertexOAuthLoginHint` managed configuration key. Claude Desktop v1.12603.1, dated 2026-06-11, added it for third-party (3P) deployments. The key pre-fills the Google account chooser that appears when someone signs in to Vertex AI. It was aimed at your situation: in organizations federated to a third-party identity provider, users land on the right account automatically instead of having to pick it themselves. Set it in your managed configuration, on computers running v1.12603.1 or later.